An agent in Claude Managed Agents can begin emitting events as soon as it has processed the message that starts it, whether or not a reader is connected yet. A program that sends its opening message and subscribes afterwards therefore risks a gap at the beginning of what it reads. Always attaching the consumer beforehand closes that gap: in the TypeScript SDK, await `client.beta.sessions.events.stream()` before calling `client.beta.sessions.events.send()`. This ordering is called stream-first.